Keeping users on their Claude accounts through an email domain change under Google Workspace SSO depends on whether Google directory sync (SCIM) is in use. With directory sync, Claude always receives the primary email, so Claude users' primary addresses stay on the old domain and the new domain becomes an alias. Without it, the admin adds verification of the new domain in Claude, retains verification of the old one, and makes Google continue sending the current addresses by means of a custom user attribute.